**Reading Claude's reply without calling the Anthropic API**

A test driver sitting on the same machine as a Claude Code self-hosted runner can get a session's replies from disk and skip the Anthropic API. It reads `$E2E_REPLY_DIR/<session_id>.txt`, a file that grows by appending as turns complete. What fills it is a Stop hook installed on the runner: at the end of a turn, Claude Code passes the hook JSON on stdin, and the hook copies out the final assistant message, found in the field `last_assistant_message`. Team and Enterprise plans have self-hosted environments as a public beta.